**Giving a session event its own parent span in Java**

Sending a session event through the Anthropic Java SDK can be recorded under an operation that the application names itself. With an OpenTelemetry `tracer` in hand, the application opens a span, makes it current for the duration of the SDK call, and closes it afterward whether or not the call throws:

```java
Span span = tracer.spanBuilder("summarize_issues").startSpan();
try (Scope scope = span.makeCurrent()) {
    // ... send the session event ...
} finally {
    span.end();
}
```

The three methods doing this work are `startSpan()`, `makeCurrent()` and `end()`.